People in Canada received access in June 2024, the month after people in Europe did. Anthropic's European launch took place in May 2024, so the order between these two regions was Europe and then Canada. The products released in both launches were Claude.ai and the Claude iOS app.